A language-learning company stores data from its Claude workspace in its own Google Cloud Storage bucket. A developer notices that nothing Anthropic wrote as safety data survives much beyond four weeks. He starts drafting an edit to the bucket's lifecycle rules so that objects last as long as those in the team's other buckets.

He should drop the edit. The bucket is customer-owned storage for Enterprise Frontier Safeguards (EFS), which is in beta, and the objects are Sealed Safety Data. On Google Cloud Storage, the bucket's own lifecycle rules do the removal: each Sealed Safety Data object is deleted after it is 28 days old. What he observed is the expected behavior.

Those rules must not be changed. Any automation that standardizes lifecycle settings across the company's Google Cloud Storage buckets should skip this one.